**Replacing `PreToolUse` / `PostToolUse` hooks: custom versus built-in tools**

`PreToolUse` and `PostToolUse` hooks from the Claude Agent SDK map to Claude Managed Agents (beta) differently by tool kind. For custom tools, the client sees every `agent.custom_tool_use` event before responding, so the hook logic goes in that handler. For built-in tools, which run in the session sandbox, set `permission_policy: always_ask` to review every call. The `auto` policy hands each evaluation to the server, and a call the server judges safe runs without reaching your client.